Every Monday, the account managers at an incident-response platform email customers to ask which Anthropic programs they have been approved for. A Go developer on the team wants the backend to look this up instead.

The answer is on each customer's user profile, the Claude Platform record that identifies one end customer's traffic. Retrieve the user profile and read `programs`, which is spelled `Programs` in the Go and C# SDKs. The field has one key per program:

- `cyber` (`Cyber` in Go and C#)
- `efs` (`Efs` in Go and C#), for Enterprise Frontier Safeguards

These are examples of the keys. Every user profile has every key, so a key's presence doesn't show that a program applies. The backend must read the value: the program applies when the value is an object whose `status` is `active`.